**Q: I keep a long-running lead session for my agent team in Claude Code, with teammates in split panes. Someone said old leads will stop working with new teammates. What's the actual rule?**

Claude Code 2.1.359 (January 5, 2027) announced a dated change for agent teams. From March 2, 2027, new split-pane teammates refuse messages from a lead that is still on version 2.1.323 to 2.1.347. The lead is the session that sends messages to the teammates.

If your lead is running a version in that range, you have two options. You can restart it, or you can run this command inside the lead session:

```
/config teammateMode=in-process
```

The refusal was announced for new split-pane teammates and that version range.